**Finding skill versions allowed despite a scan verdict**

An administrator can allow a skill version even though its security scan returned a verdict against it, and the allowance can later be revoked. Both the grant and the revocation share one activity type in Anthropic's Compliance API feed: `claude_skill_security_scan_override_updated`. The scan itself, once it has finished with a verdict, is logged separately as `claude_skill_security_scan_completed`. A skill that works as a plugin produces neither of these; its scans and overrides are filed under the matching `claude_plugin_security_scan_*` names.